A team building a legal-research assistant keeps a spreadsheet of Claude features to avoid, compiled when they used Amazon Bedrock. They are moving to Claude Platform on AWS and plan to carry the list over.

The list doesn't apply. Bedrock is partner-operated and offers a feature subset, while Claude Platform on AWS is operated by Anthropic and should be treated as the first-party Claude API, with same-day parity apart from per-feature exceptions. Calls such as `client.messages.create(...)` and `client.beta.sessions.*` are written as they would be with `Anthropic()`.

For Managed Agents, only three things differ on Claude Platform on AWS:

1. A session runs autonomously, without user events, for at most 6 hours before it needs reauthentication.
2. Sessions on self-hosted environments cannot attach memory stores.
3. Self-hosted workers authenticate with IAM/SigV4 or an AWS-Console API key, plus the `AnthropicSelfHostedEnvironmentAccess` managed policy.